**`overageEnabled` and `pasted_content`**

`overageEnabled` is a field that version 0.3.295 of the TypeScript Claude Agent SDK added to `SDKRateLimitInfo`. On usage-limit warnings it tells whether the account has extra usage turned on. `pasted_content`, a field on user messages, was given a limit in the same version: it began to be ignored when it holds over 1,000 entries and blocks in all.